**Does the credential's label go inside `auth`?**

*First time building a Claude Managed Agents vault credential for an environment variable. I can't tell what nests where.*

The label, `display_name`, is top-level. The rest belongs in `auth`:

```json
{
  "display_name": "Notion API key for sandbox",
  "auth": {
    "type": "environment_variable",
    "secret_name": "NOTION_API_KEY",
    "secret_value": "ntn_your-secret-here",
    "networking": {
      "type": "limited",
      "allowed_hosts": ["api.notion.com"]
    },
    "injection_location": { "header": true, "body": false }
  }
}
```

`type` marks the credential kind, `secret_name` is its key within the vault, and `secret_value` is the real API key. `networking` sets the hosts the secret can be substituted for. `injection_location` is optional and picks the parts of the request that receive it. This credential type isn't supported with self-hosted sandboxes, since it requires Anthropic-managed egress.